**Measured cost on one Claude configuration landed slightly over my per-task limit in screening. Is it out?**

That depends on the noise, the variation you'd see between repeated runs of the same setup. In a latency sweep over Claude model, effort and thinking configurations, cost denies a configuration a full pass only when it measures above the cost limit by more than the noise. In that case it's marked "above your cost limit" and goes no further. A cost per task within the noise of the limit counts as within it.

If yours is only slightly over and inside the noise, it stays in. Every configuration that is neither marked this way nor dropped as a clear loser gets the full eval.